**`permission_policy: "always_ask"` (TypeScript Agent SDK)**

`always_ask` makes every call Claude makes to an in-process MCP tool need approval, even when an `allowedTools` entry or allow rule covers the tool. The call goes to the `canUseTool` callback or the `permissionPromptToolName` tool unless it is decided first. A mod in a plugin the application loads can approve it. In `dontAsk` mode it is denied unless a mod approved it. In `auto`, `plan` and `bypassPermissions` mode it can be approved before reaching the callback. The policy requires Agent SDK v0.3.301 and Claude Code v2.1.301 or later.

```typescript
tools: [{ name: "delete_record", permission_policy: "always_ask" as const }]
```